**Q: I run the office side of our firm. Does the Clio plugin for Claude touch our practice records at all, and would it change one without telling me?**

The Clio plugin works with your firm's records in Clio Manage. You can check a matter's status, parties and deadlines, find documents and notes, review tasks and the calendar, and log time. As for changes, the plugin's listing says that Vincent, Clio's legal AI agent, asks before it creates or changes a record, and Claude puts that request to you. The listing also says that Claude reaches only what your Clio permissions allow. Clio Work is required, and available features depend on your plan.